A cost dashboard for a news translation service tracks Claude spending across three routes: Amazon Bedrock, Vertex AI, and direct calls to the Claude API. The developer hears that a pricing change arrived in late September 2025 and plans to revise the assumptions for all three.

Only two of the routes need review. On September 29, 2025, Anthropic introduced global endpoint pricing for Amazon Bedrock and Vertex AI. Claude API pricing was unaffected by that change. The developer should look up global endpoint pricing for the Bedrock and Vertex AI traffic and update those two rows of the dashboard accordingly. The row for direct Claude API calls needed no adjustment on account of the September 29 change.